Andre builds accounting software and runs agent teams in Claude Code. He wants to change how the teammates appear on his screen. While looking through his home directory, he also finds an old entry in `~/.claude.json` that he once added to choose a default model for them.

The display question belongs to `teammateMode`, which chooses how agent team teammates display. It can go in any settings file: user (`~/.claude/settings.json`), project (`.claude/settings.json`), local (`.claude/settings.local.json`) or managed.

The old entry is `teammateDefaultModel`, a global config key, meaning one of the keys Claude Code keeps in `~/.claude.json` instead of a settings file. It was removed in Claude Code v2.1.234, so on that version or a later one Andre shouldn't count on it to pick a teammate's model.